A Claude Enterprise member who already has a $750.00 monthly override can be moved to $900.00 with one request and no cleanup. The Spend Limits API sees that the user and period match an existing override and replaces its value in place. This upsert, keyed on the `(scope, period)` pair, is how `POST /v1/organizations/spend_limits` behaves, given a key with `write:spend_limits`. The Python SDK's beta `set` method makes the call, with the USD amount in cents:

```python
client = anthropic.Anthropic()

spend_limit = client.beta.organization.spend_limits.set(
    scope={"type": "user", "user_id": "user_01AbCdEfGh"}, amount="90000"
)
```